**I thought everything my agent writes in a Claude Managed Agents container gets saved. Does the folder matter?**

It does. What the agent writes to `/mnt/session/outputs/` is persisted, and files written anywhere else in the container are not. The persisted files are surfaced through the Files API, a separate beta feature, when you pass `scope_id=<session_id>` along with the Managed Agents beta header `managed-agents-2026-04-01`.

Tell the agent where its deliverables belong. The Claude Cookbook data analyst agent handles this in its system prompt, which instructs it to write a single self-contained `report.html` to `/mnt/session/outputs/`. A report saved to some other directory in the container would not be kept.